# Telemetry destination changes in the Compliance API activity feed

The Compliance API endpoint `GET /v1/compliance/activities` on Claude Platform lists compliance activities for the caller's tenant. Several activity types concern telemetry destinations, the endpoints an organization registers to receive telemetry such as trace spans.

## Configuration changes

A `platform_telemetry_destination_updated` activity records that a destination's configuration was updated. Its optional `updates` array holds field-level value changes, which always appear in this order:

1. `endpoint_url`, when the endpoint URL changed
2. `traces_endpoint_url`, when the traces URL changed
3. `traces_content_mode`, when the content mode changed
4. `workspaces`, when the workspaces type ("all", "include" or "exclude") changed

If none of these four changed, the array is empty. Every entry has a `type` that names the destination field, plus two strings, `previous_value` and `current_value`. Besides the four names above, `type` can also be `unspecified`.

```json
{"type": "workspaces", "previous_value": "all", "current_value": "include"}
```

## Membership changes

A destination with an "include" list covers the workspaces on that list, while an "exclude" list covers every workspace except those listed. The list type therefore decides what a membership activity means.

`platform_telemetry_destination_workspace_added` says that a workspace joined the list. Under "include", the destination begins to receive that workspace's spans. Under "exclude", it stops receiving them.

`platform_telemetry_destination_workspace_removed` says that a workspace left the list, either through a change to the list or because the destination itself was deleted. Under "include", delivery of that workspace's spans ends. Under "exclude", the destination receives them again, unless the destination was deleted.